Sending an Admin API key in `x-api-key` will not authenticate a request that lists or creates federation issuers, federation rules or service accounts on Claude Platform. Those resources belong to Workload Identity Federation (WIF), and their management endpoints take an OAuth bearer token with the `org:admin` scope, together with the API version header, on every request. With curl, the token goes in the `authorization: Bearer` header. All of these Admin API endpoints sit beneath `https://api.anthropic.com/v1/organizations/`.